**Review comments on a Linked billing integration plan**

The plan under review describes an app that uses Linked billing on the Claude API, where customers link their organizations and pay Anthropic for the requests the app bills to them. Each quoted line is followed by the reviewer's comment.

> "Every Claude API request needs the Linked billing beta header."

That is broader than the requirement. The header value `user-profiles-billing-2026-10-01` is needed only when a request sends `billing_policy`. Please narrow the sentence to those requests.

> "The interface is stable, so no follow-up work is scheduled."

Linked billing belongs to Claude Platform OAuth, which is a Beta Service. It is prerelease software, provided under our agreement with Anthropic (the Commercial Terms of Service, for example) and the Service Specific Terms. Endpoints, parameters and behavior can change while the beta runs, and it might not be suitable for production use. Record that as a risk.

> "An ended connection is detected by `user_profile_billing_not_authorized`."

This covers one of two outcomes. When a test user is removed, new requests billing the organizations they connected are refused with that code, typically within about 10 seconds. A request carrying the ended connection's access token can get a `401 authentication_error` instead. Handle both.

> "After launch, smoke tests keep billing our own organization through its link."

Confirm our account setup first. If Anthropic has limited our organization to billing customers, a link to the organization that owns the app works only during **Testing**. Once we publish, requests billed through it get `linked_billing_required`.